`shared/latency-optimization/levers.md` is organized by heading, one for each latency lever, a lever being a change that may shorten the wait in a Claude application. Under a heading, an agent using the claude-api skill learns what the lever is, when it suits, what it risks and which docs page to fetch. The `latency-optimize` workflow has the agent open the file at that lever's heading when needed, not earlier. On facts that can change, such as limits or prices, the fetched page wins.